**My Claude Tag settings update returned 409 while a colleague was editing the same channel. Did my change go through?**

Probably not. The Claude Tag API (beta, Claude Enterprise only) can return a `409` conflict error when another change is made while your request is running, and that error usually means it stored no setting. "Usually" is not "always", so don't treat the `409` as a guarantee that nothing was written. Read the Slack channel or workspace again to see what it holds now, including your colleague's change, and then decide whether to send your update again.